A procurement specialist comparing AI vendors has a row on her checklist that asks whether data collected for safety purposes could be reused to improve the vendor's systems, including its abuse detectors.

For Enterprise Frontier Safeguards (EFS), Anthropic's statement is "We never train on your data." Inputs and outputs are used only for automated safety monitoring, the layer that looks for patterns of misuse across many requests, and never for model or classifier training. Classifiers are the real-time safeguards that screen individual Claude requests for potential harm, so the statement covers those as well as the models.

Her notes should record the condition that Anthropic attaches: the guarantee applies once EFS is live with the customer's own bucket.